An engineer at a bike repair shop wants to prove that Claude can put one appointment on the calendar before he builds anything larger. The smallest tool-using program on the Claude API is enough: one tool, one user message, one tool call and one result. A tool is a function described to Claude and run by the developer's code.

In the Anthropic Python SDK, the exchange takes two `client.messages.create` requests. The first sends the customer's message with the tool definition, and the response carries a `tool_use` block holding the call. His code then creates the appointment. The second request returns the outcome in a `tool_result` block, and its response is the natural-language reply for the customer. This single-tool, single-turn design assumes exactly one call. Tasks that need several calls require a loop instead.